If the toggle called "Enable extra usage" or "Turn on usage credits" in claude.ai Organization settings won't switch on for you, the people who can help are your primary owner, an organization owner and your Anthropic account team. That toggle matters to organizations on a seat-based Claude Enterprise plan, which have to enable it to meet the prerequisites of the Spend Limits API. Organizations on a usage-based Enterprise plan skip the step. In both cases the API itself demands a Claude Enterprise plan.